# Glossary: terms that appear in a Claude tool search exchange

Tool search is a server-side tool on the Claude Messages API. It lets Claude look through a tool catalog and load only the definitions it needs. These terms appear in its requests and responses.

**Deferred tool.** A tool definition marked `defer_loading: true`, which Claude discovers by searching. One request can hold as many as 10,000 of them.

**Pattern and query.** The text that Claude searches with. A regex pattern may be at most 200 characters long, and a BM25 query at most 500.

**`limit`.** A field in Claude's search input that sets how many matches come back. Without it a search yields up to 5 tools. Any integer between 1 and 10,000 is valid.

**`server_tool_use`.** The block type that represents the search call. In a stream it arrives in a `content_block_start` event, with an ID prefixed `srvtoolu_` and a name like `tool_search_tool_regex`.

**`input_json_delta`.** The delta type inside `content_block_delta` events that carries the search input. Its `partial_json` field contains text like `{"pattern":"weather"}`.

**`tool_search_tool_result`.** The block that reports the outcome. A stream goes quiet while the search executes, then delivers this block in a fresh `content_block_start` event. Its `tool_use_id` repeats the ID of the `srvtoolu_...` call.

**`tool_references`.** The list inside the result's `content`, which has type `tool_search_tool_search_result`. Each entry names a discovered tool, as in `{"type": "tool_reference", "tool_name": "get_weather"}`.

**`usage.server_tool_use`.** A usage object in the response. It contains no field for tool search, because tool search is not metered as a separate server tool. Definitions loaded by a search count toward input tokens, as every tool definition does.